**New to the Claude app here. I asked for a Word doc on my phone, tapped "Download", and it threw me into another app. Did I do something wrong?**

Nothing went wrong. On Claude Mobile, which covers Claude for iOS and Claude for Android, tapping "Download" on a file Claude created opens that file in one of two places: the system preview or a separate app. A .docx file opening in the Word app is an example of the second case, so jumping out of Claude and into Word is the expected result.

If a different file you made with code execution and file creation shows up in your phone's built-in preview instead, that is the other normal outcome of the same button.